A roofing contractor checks his laptop between jobs and wants one screen that tells him whether the crew gets paid this week.

In Anthropic's Small Business plugin, the plan-payroll skill makes a visual artifact its default output: an HTML page in the house style. The cash verdict (covered, tight, or short) appears as the lead stat tile. The overdue-invoice reminders that were sent, and their projected collections, are set in tabular-nums, meaning digits of equal width that line up in columns. The staged run's totals follow, with a pill, a small badge, on any flag left open. Projected cash is labeled projected.

If the contractor's stored output preference is "best for skill," he gets the same page. The skill's reason is that this output is one screen that answers "can I make payroll."